**The `resume` option in the Claude Agent SDK**

`resume` is the Claude Agent SDK option that takes a session ID and picks up that exact session, the conversation history stored from a past run. It is required in two situations: when an app has multiple sessions, such as one per user in a multi-user app, and when you want to return to a session that isn't the most recent. To use it, capture the session ID and pass it to `resume`.